A website owner may want visibility in two places at once: in the results of search engines and in the answers that AI assistants give. Pursuing both from inside Claude is the stated purpose of a plugin in the Claude marketplace called Hermoso SEO & AI Search. Its listing opens with that goal: "Get your website found in search engines and named in AI answers, from Claude".